Priya maintains a research assistant in Python that searches a company wiki over dozens of steps. When the history grows long, her own code asks for a summary, deletes the old messages and pastes the summary in by hand.

The Claude API's `compact-2026-09-04` beta covers this job and leaves the timing to her. A request with the `compaction` param returns a single `compaction` block, which replaces the messages it summarizes. Because Priya uses the tool runner in the Anthropic Python SDK, `client.beta.messages.tool_runner()`, which calls her tools in a loop, she only needs `runner.compact_before_next_turn()`. The runner doesn't add the beta, so she passes it herself:

```py
runner = client.beta.messages.tool_runner(
    max_tokens=1024,
    model="claude-sonnet-5-6",
    betas=["compact-2026-09-04"],
    tools=[search_docs],
    messages=[{"role": "user", "content": "Find every page that mentions rate limits."}],
)
for message in runner:
    if message.usage.input_tokens > 100_000:
        runner.compact_before_next_turn()
```